A new hire at a hotel group follows a colleague's tip for getting on-brand decks from Claude: open the + menu in the message box and choose **Design system**. The option isn't there.

Design systems teach Claude a brand's colors, type and components, and whether the entry appears depends on the plan and on organization settings. They're in beta on Pro, Max, Ultra, Team and Enterprise plans, and aren't available on the Free plan.

On Team and Enterprise plans, an owner turns the Design systems template on under Organization settings > Artifacts. On Enterprise it starts switched off, so that setting is the first thing to check. An Enterprise owner may also have limited design systems to some groups. If the hotel group is on Enterprise and the template is on, the new hire should ask an owner whether such a limit applies.